Claude can be given a visual style in the prompt for a spreadsheet dashboard, alongside the data and feature requests. One example asks for a sophisticated financial dashboard with a "quiet luxury," editorial aesthetic, then spells out what that means: a muted sage green accent, abundant whitespace and restrained typography. The styling becomes visible only in the downloaded file, since the chat preview shows basic data structure without the formatting and typography.